**The limit on cache breakpoints in a Claude API request**

Cache breakpoints, the `cache_control` markers that define how much of a request Claude's prompt caching stores, are limited to four in total per request. Using more than one gives flexibility in what gets cached when different parts of the request change. For example, one breakpoint can be placed on the last tool definition to cache the tools, and another can be added partway through the conversation history.